With on-demand compaction (the Claude API's `compact-2026-09-04` beta), the field `output_config.task_budget.remaining` must never be sent. The ban covers the compaction request, which is the call that asks for a summary through `"compaction": {"type": "summarize"}`. It extends to every request that contains the resulting `compaction` block, the signed summary. In either case, including the field makes the API answer with HTTP status 400.